Code with Claude is an Anthropic event designed for software developers, engineers and technical leaders who are building with AI. Anthropic says that attendees will find sessions tailored to their level, whether they are just getting started with Claude or are already experienced builders. This audience description appeared in the information for Code with Claude: Extended Tokyo, scheduled for 11 June 2026.